**Q: Can I keep Claude from launching certain subagents in Claude Code? I want to turn off Explore and one of my own, though I suspect the built-in ones can't be disabled.**

They can: the same rule works for built-in and custom subagents. Claude starts subagents with the Agent tool, and you stop it from starting a specific one by adding a rule to the `deny` array under `permissions` in your settings. Use the format `Agent(subagent-name)`, with one rule per subagent:

```json
{
  "permissions": {
    "deny": ["Agent(Explore)", "Agent(my-custom-agent)"]
  }
}
```

The text in parentheses has to match the subagent's name field. Here `Explore` is the built-in agent for searching and analyzing codebases, and `my-custom-agent` stands for your own. The `--disallowedTools` CLI flag accepts the same format.